To get accurate anatomical drawings in an explorer built by Claude, the example prompt from Claude Academy points to existing artwork and forbids Claude from drawing its own diagrams. The chosen SVG files hold accurate illustrations whose elements already carry UBERON ontology IDs for targeting. They are to be placed straight into the HTML, so no fetch requests are needed. The files are `homo_sapiens.male.svg` and `homo_sapiens.brain.svg`, both from `@ebi-gene-expression-group/anatomogram` on npm.